`ask` is the permission outcome in Claude Managed Agents under which a tool call waits for the client's decision. A call evaluates to `ask` in two cases. The first is a tool configured with `permission_policy: { type: 'always_ask' }`. The second is a tool whose policy is `{ type: 'auto' }`, for a call on which the server reached no determination.